A core facility analyst is combining single-cell runs that differ in three ways at once: the experimental batch, the person who donated the tissue, and the technology used to sequence it. One batch column cannot describe all of that. For this case, the scvi-tools skill in Anthropic's bio-research plugin shows how to give scVI, its unsupervised integration model, categorical covariates beyond batch. They go into `categorical_covariate_keys` when the data is registered with `scvi.model.SCVI.setup_anndata`, next to the usual `layer="counts"` and `batch_key="batch"`.

```python
scvi.model.SCVI.setup_anndata(
    adata,
    layer="counts",
    batch_key="batch",
    categorical_covariate_keys=["donor", "technology"]
)

model = scvi.model.SCVI(adata, n_latent=30)
model.train()
```

The list `["donor", "technology"]` is the integration reference's own example. The batch key stays in place, and the covariates are added to it.